**`next_page` in List Events (Claude Managed Agents, beta)**

`next_page` is a field in the response of List Events (`GET /v1/sessions/{session_id}/events`) in the Claude Managed Agents API. It is an opaque cursor for the following page of events, and it is null when no more results remain. Send the value back unchanged as the `page` query parameter:

```bash
curl "https://api.anthropic.com/v1/sessions/$SESSION_ID/events?page=page_MjAyNS0wNS0xNFQwMDowMDowMFo=" \
    -H 'anthropic-version: 2026-10-21' \
    -H 'anthropic-beta: managed-agents-2026-04-01' \
    -H "Authorization: Bearer $ANTHROPIC_API_KEY"
```